Does your application edit `system`, `tools`, or earlier messages in a Claude API conversation that contains thinking blocks? It helps to know before you set `prefix_mismatch_behavior` to enforce the prefix check. Since September 14, 2026, requests with the `thinking-binding-controls-2026-08-01` beta header have been able to surface the evidence in `input_transformations`: an entry for a block that failed the check yet went to the model as is, since enforcement was off for that request. Log the entries of type `thinking_mismatch_allowed`.